The IT administrator of a language school wants lesson recordings saved once a day, without copying the same lesson twice.

The batch archiving example in the Recording & Transcription guide of the Zoom plugin for Claude fits this need. Its function, `downloadPendingRecordings`, asks the Zoom API for recordings from the last 7 days, then loops over the returned meetings. A meeting is archived only when its identifier, `meeting.uuid`, is not already archived:

```javascript
for (const meeting of response.data.meetings) {
  if (!isArchived(meeting.uuid)) {
    await archiveRecording(meeting);
  }
}
```

A cron schedule, a timed job runner, calls the function daily:

```javascript
cron.schedule('0 0 * * *', downloadPendingRecordings);
```

The job exists because Zoom cloud recordings auto-delete based on account settings (30-120 days). The helpers `isArchived` and `archiveRecording` are called in the example but not defined there.